A maintainer of an internal task runner sees a restricted command fail and wants to show users what was blocked during that particular run.

The Anthropic Sandbox Runtime library records violations observed while a wrapped command runs: seatbelt log lines, seccomp events and proxy denies. Each one is stored under an attribution key, the string that ties a violation to a command. By default the key is the wrapped string itself.

Two functions look violations up by that same key: `annotateStderrWithSandboxFailures(key, stderr)` and `getViolationsForCommand(key)`. With the default key, the maintainer passes the string that was given to `wrapWithSandbox`:

```typescript
const wrapped = await SandboxManager.wrapWithSandbox(command)
// ... run it ...
const annotated = SandboxManager.annotateStderrWithSandboxFailures(
  command,
  stderr,
)
```

Passing a per-invocation `commandId` when wrapping makes that id the key instead, and the README recommends doing so.